A freight broker runs the same dispatch agent in two places: a Bedrock account that has used Claude since spring 2026, and a Vertex project that first called Claude in October 2026. Only the Vertex deployment returns 400s on long chats.

The agent edits its history and leaves `prefix_mismatch_behavior` unset. That field controls what preserved thinking does when the conversation before a replayed `thinking` block has changed. For models other than Claude Opus 5.6, Claude Sonnet 5.6, Claude Fable 5.2, Claude Mythos 5.2 and Claude Mythos 5.1, the 400 on Bedrock and Vertex applies to accounts and projects that first used Claude there on or after August 31, 2026. Earlier accounts and projects might or might not get it.

The October project falls under the rule, while the older Bedrock account has no exemption to rely on. The broker fixes the edits or sets the field in both deployments.